**The plan step in the math-proof siege skill**

`/math-proof:siege`, a skill in the math-proof plugin for Claude Code, attacks one hard mathematics problem over a series of rounds. Each round opens with a plan step carried out by a sub-agent called the judge. The instructions for this step, known as the plan brief, cast the judge as the director of a structured multi-round attempt. The judge composes queries, each query goes independently to a deep reasoning engine with a very large thinking budget, and the results return as files. Before composing the next round, the judge folds whatever those files established into a running summary.

All of the judge's material lives in the run directory, written DIR. The problem is in `problem.md` and the judge's running notes are in `notes.md`. The previous round's summary is `summary.md`, which does not exist in round 1. The claims ledger, `ledger.md`, is absent or empty until something is recorded. `index.md` gives each query's status, and the results are the files `round{r-1}_q*.answer.md` whose status is "answered", together with any `extra_q*.answer.md` files.

The brief fixes a reading order. The problem, notes, summary, ledger and index come first, and the previous round's result files come after them. Each file is read once, in full.

The summary is then rewritten from scratch into `DIR/round{r}_summary.md` and kept under 6000 words. The new version replaces the old one, and later rounds and the final proof assembly depend on it for their knowledge of what came before, so the judge must carry forward everything that is still relevant.